Chloé, a freelance developer, keeps a client project in a repository on her laptop and has no GitHub account. She would like Claude Code to run its commands on a remote machine and assumes the missing account rules that out.

Claude Code cloud sessions, which by default run shell commands and file edits in an isolated, Anthropic-managed virtual machine, have two requirements. The first is a Claude subscription. The second is a connected GitHub account, needed to work in a GitHub repository. There is an exception that covers Chloé: when she launches from the CLI with the `--cloud` flag, she does not need a GitHub account if Claude Code bundles and uploads her local repository. The subscription is still required in that case.